The trust policy and permissions that you copy from the CloudFormation template each need an adjustment when you create IAM roles with your own tooling for Enterprise Frontier Safeguards (beta) customer-owned storage on Amazon S3. In the trust policy, set the external ID to the value shown by the **Your own tooling** option in the Claude Console's **Create in AWS** step, and change nothing else. In the permissions, swap the template's references for your own values, including your region and your KMS key's ARN.